**The derived subscription `id`**

`id` is a deterministic value that the server computes over a webhook's subscription key in the MCP Events Extension proposal (SEP-3415, 2026-10-05), for example a truncated SHA-256 of the key's canonical serialization. It is returned by `events/subscribe` and sent on every delivery:

```
X-MCP-Subscription-Id: sub_a3f1c8e2b0d49f7e
```

The `id` is a routing handle and not a capability. It MAY be logged, no method accepts it as input, and knowing another tenant's `id` authorizes nothing.